**`description` is not bound by the manifest's 500-character limit**

`description` on a plugin object in the Claude Enterprise Plugins API does not always repeat the manifest. It can hold the full `description` of one of the plugin's skills instead. In that case it can exceed the 500 characters that an uploaded manifest allows for its own description. The value can also differ from `.claude-plugin/plugin.json` in the files downloaded for that version, so equality between the two should not be assumed.